`ClaudeModel` is the type of model identifiers in Claude for Foundation Models, the beta Swift package for Apple's Foundation Models framework. There are two ways to get a value. One is a compiled-in constant, shown here with `auth` holding the credential:

```swift
ClaudeLanguageModel(name: .opus5_5, auth: auth)
```

The other, for a model ID that isn't compiled in, is to construct a `ClaudeModel` and state its capabilities explicitly.